Leila, the lone systems administrator at an architecture firm, has been asked to give each employee individual Claude Desktop settings from a central service, and she wants the order of work before she starts.

What she is building is a bootstrap server, an HTTPS endpoint her firm hosts that returns each user's configuration. The setup has five steps:

1. Choose how the app authenticates to the server, and follow the steps for that mode.
2. Host an HTTPS endpoint that authenticates and authorizes each caller.
3. Return the caller's configuration as JSON, including every key to be applied, since keys the server can set aren't inherited from MDM (mobile device management).
4. Put the bootstrap keys that point at the server on each device, through an MDM profile or an imported JSON file.
5. Open Claude Desktop on a test device, and sign in if the app asks.